Tool use under extended thinking carries two restrictions in the Claude Messages API. Forcing a tool call returns an error. Thinking between tool calls is not on by default and needs a beta. Both apply to requests that set `thinking` to type `"enabled"` with `budget_tokens`, the deprecated fixed-budget mode for earlier models such as Claude Opus 4.5. Anthropic's extended thinking reference spells out both rules.